**The `X-Sender` allowlist in `webhook.ts`**

`X-Sender` is the HTTP header that the TypeScript sample Claude Code channel `webhook.ts` uses to gate inbound POSTs. Its allowlist holds one value, `dev`, and every other sender receives 403. This is a stand-in for local testing only. A real chat bridge would check the platform's user ID, and it would POST outgoing messages to the chat platform instead of writing them to an SSE stream. Channels, MCP servers that push events into a session, are in research preview and need explicit enablement for Team and Enterprise.

```ts
const allowed = new Set(['dev'])

const sender = req.headers.get('X-Sender') ?? ''
if (!allowed.has(sender)) return new Response('forbidden', { status: 403 })
```